# Troubleshooting: a third-party API rejects a vaulted key in Claude Managed Agents

These checks apply to `environment_variable` vault credentials, which code in the sandbox sees as an opaque placeholder until the real secret is substituted at egress. They need Anthropic-managed egress, so self-hosted sandboxes do not support them.

**The service returns its own authentication error, and the key travels in the body.** Check where the credential was made. The Console creates header-only credentials by default, whereas an API create that omits `injection_location` (the setting for which request parts get the secret) enables both header and body. With body substitution off, a key sent in a form or JSON field goes out as the literal placeholder, because a disabled location is neither substituted nor stripped. Tick body injection in the Console form, or `POST` the credential with:

```json
{"injection_location": {"body": true}}
```

**The request fails for one particular domain.** Two networking layers must agree. The credential's `networking.allowed_hosts` decides which requests use the secret and does not grant permission to make them. The environment must also let the agent reach the domain, either through `unrestricted` networking or by listing the host in its own `allowed_hosts`. If either list lacks the domain, the secret-substituted request fails.

**A CLI exits at startup before any network call.** It probably validates the key's format locally, for instance by checking for an `sk-` prefix. Inside the sandbox it can only see the placeholder, which may fail that check.

**A signed request is refused.** Clients that derive a signature from the secret, AWS SigV4 being one example, compute it in the sandbox from the placeholder. The service rejects the resulting request.